A flashcard generator for nursing students, built on the Claude API, has a changelog listing three speed tweaks, all marked "done". Its developer can no longer remember which ones were tested against answer quality and which were only clocked with a stopwatch.

Latency work on the Claude API gives every change one of three status tags. *Measured* means the change was timed and also checked on the eval, the project's set of tasks that scores answer quality. *Quality not checked* means it was timed at most. *Proposed* means it is still only a proposal.

Here, the shorter prompt that was timed and passed the eval is *measured*. The lower effort setting, timed on a few requests but never scored, is *quality not checked*. The streaming idea that nobody has run is *proposed*. Only the first can be called a win.